A privacy program manager is preparing a briefing for her general counsel. She has skimmed new texts on selling data, reporting security incidents and moving data abroad, and she needs to know what each type usually involves.

Anthropic's claude-for-legal repository includes the privacy-legal plugin, whose reg-gap-analysis skill compares a regulation with current policy and practice. Three of its six rough categories match her reading:

- **Data broker / ad-tech regime:** registration, opt-out and deletion mechanisms.
- **Breach-notification regime:** either standalone or embedded in a broader law, so it may not appear as a statute of its own.
- **Cross-border transfer regime:** adequacy, mechanism and assessment requirements.

The skill uses these labels when scoping what is new in a regulation. For each category that proves relevant, it tells Claude to research the currently operative requirements and cite primary sources before the gap analysis is drafted.